Downloading Anthropic's zero data retention (ZDR) eligibility list with the SDK or CLI needs no manual beta, which can hide the fact that marking a user profile does. Leave the beta off the update and you get a `400`. Avoid sending any beta whose name begins with `user-profiles-` on that request, and reuse the same header when reading the mark back. The beta to pass is `platform-efs-attestation-2026-11-05`, shown here in Python with placeholder IDs:

```python
client.beta.user_profiles.update(
    "uprof_...",
    policy_attestations={
        "efs_edc_20261119": {"type": "list", "eligibility_list_id": "elst_..."}
    },
    betas=["platform-efs-attestation-2026-11-05"],
)
```